**Q: OTPS showed up in a Claude API latency report. What is it, and does the initial wait count toward it?**

OTPS is output speed, expressed in tokens per second. It describes how fast a Claude response arrives between its first token and its last. The initial wait falls outside that window: the delay from sending the request to the first token is a separate measure, time to first token.

Thinking tokens are included in output speed, so both the token count and the timing window should cover them. As an illustration, a response with 900 output tokens, thinking included, that takes 10 seconds from first token to last has an output speed of 90 tokens per second.